**Q: Is the compaction block a one-time thing? I figured I send it on the next turn and Claude remembers it after that.**

It goes on every later request. With on-demand compaction on the Claude API (beta), the returned assistant message replaces the messages you sent in the compaction request, and from then on each request needs exactly one `compaction` block, in first position, plus the `compact-2026-09-04` header. Leave the block untouched, `signature` included.

In Python, where `summary` is the response to the compaction request:

```python
history = [{"role": "assistant", "content": summary.content}]
history.append({"role": "user", "content": "Now do the same for Ingredient."})
response = client.beta.messages.create(
    model="claude-opus-5-6",
    max_tokens=2048,
    betas=["compact-2026-09-04"],
    messages=history,
)
```

A later request without the block can pass with no error, but Claude then gets no summary.